Challenge, solution and quantified results form the core of a customer case study, followed by a testimonial quote and a call to action such as getting a demo. Ahead of that narrative, a snapshot box gives the customer's name, industry and company size along with the product used and the key result, under a title shaped as "[Customer] achieves [result] with [product]". Anthropic's marketing plugin, in the knowledge-work-plugins repository, provides this outline through its `content-creation` skill.